**Which env vars for file-based SPIFFE auth with the Anthropic Python SDK?**

Five. Point `ANTHROPIC_IDENTITY_TOKEN_FILE` at the file where the spiffe-helper sidecar writes the JWT-SVID (the workload's SPIFFE identity token), for example `/var/run/secrets/anthropic.com/token`. Then set `ANTHROPIC_FEDERATION_RULE_ID`, `ANTHROPIC_ORGANIZATION_ID`, `ANTHROPIC_SERVICE_ACCOUNT_ID`, and `ANTHROPIC_WORKSPACE_ID`.

The client constructor needs no arguments, because it reads those variables itself. This example calls the Claude API with the model `claude-opus-5-6`:

```python
import anthropic

client = anthropic.Anthropic()

message = client.messages.create(
    model="claude-opus-5-6",
    max_tokens=1024,
    messages=[{"role": "user", "content": "Hello, Claude"}],
)
print(next(block.text for block in message.content if block.type == "text"))
```

File-based authentication works in every SDK language, not only Python.